# Questions and answers: Claude Code login fails with an email mismatch under Entra ID

These answers cover Claude Enterprise plans and Console organizations that use SCIM provisioning with Microsoft Entra ID.

**Why does the Claude Code CLI show an email mismatch error during authentication?**
It is one symptom of SCIM, which provisions seats, and single sign-on (SSO) drawing the person's email from different Entra attributes. A related symptom is the message "Check which account you're signed in to," which appears when the SSO callback carries a different email than the one entered at login.

**The admin already changed the SCIM mapping. Is that enough?**
Not by itself. Both sides must be checked and updated so that they agree. SCIM is under Enterprise applications → Provisioning. SSO claims are under Single sign-on → Attributes & Claims or App registrations → Token configuration. Where `userPrincipalName` is in employee-ID format instead of a real email, SCIM should be switched to the `mail` attribute.

**What is different for an OIDC app?**
The admin goes to App registrations rather than Enterprise applications, opens the Claude OIDC app, and clicks "Token configuration." The `email` optional claim there should match the SCIM attribute mapping. If it was never configured as an optional claim, it has to be added on that page.

**What does the developer do after the fix?**
Run the login again:

```
claude auth login --sso
```

A Console organization uses this form instead:

```
claude auth login --console --sso
```

In either case, the developer confirms that the email matches their provisioned seat.